**One list, several kinds of entry: reading session resources in the Anthropic Java SDK**

Things attached to a Claude Managed Agents session (beta), such as uploaded files and GitHub repositories, are called resources. Because they differ in kind, the Java SDK returns them as a discriminated union: one entry type that holds one of several variants, with a test method and a conversion method for each.

The call `client.beta().sessions().resources().list(session.id())` fetches a session's resources, and the entries are in `.data()`. For a file, `entry.isFile()` is the test and `entry.asFile()` the conversion. For a repository, the pair is `entry.isGitHubRepository()` and `entry.asGitHubRepository()`. Test first, then convert. Both variants offer `id()` and `_type()`.

```java
var listed = client.beta().sessions().resources().list(session.id());
for (var entry : listed.data()) {
    if (entry.isFile()) {
        var f = entry.asFile();
        System.out.println(f.id() + " " + f._type());
    } else if (entry.isGitHubRepository()) {
        var r = entry.asGitHubRepository();
        System.out.println(r.id() + " " + r._type());
    }
}
```

A resource has an identity of its own. When a file is attached with `client.beta().sessions().resources().add(...)`, the call returns a resource object, and `resource.id()` begins with `sesrsc_`, as in `"sesrsc_01ABC..."`. That value names the attachment and is separate from the ID of the uploaded file.

Detaching uses the resource ID. It is the first argument of `delete`, and the session ID travels inside `ResourceDeleteParams`, a class in `com.anthropic.models.beta.sessions.resources`:

```java
client.beta().sessions().resources().delete(resource.id(), ResourceDeleteParams.builder()
    .sessionId(session.id())
    .build());
```

The argument order differs across the three calls: `add` and `list` begin with the session ID, while `delete` begins with the resource ID.